**Homework before clicking accept**

Find out how linked organizations are affected by getting access, and be ready to confirm the program requirements. A Claude Platform company does this reading ahead of time because, once it has accepted, it has no way to reverse the step on its own. The acceptance happens just once, in the Verification Portal, and brings both Enterprise Data Controls and the beta Enterprise Frontier Safeguards (EFS) program under the same EFS terms.